"X should contain integers" is one of the common issues listed in the scvi-tools data preparation reference of Anthropic's Bio-Research plugin. The reference attributes it to normalized data sitting in `adata.X`, the main matrix of the AnnData object, whereas scvi-tools needs raw integer counts. Its solution is to use `layer="counts"`, so that the model is registered against the layer holding raw counts.

```python
scvi.model.SCVI.setup_anndata(
    adata,
    layer="counts"  # Specify layer with raw counts
)
```